**Our backend tidies history before each Claude API call: it reformats old assistant replies and shortens early user messages. That has been harmless for years. Still fine?**

Not on models with preserved thinking, such as Claude Fable 5.2, Claude Opus 5.5 or Claude Haiku 5.5. Preserved thinking ties each thinking block to the `system` prompt, the `tools` and every message ahead of it, so tidying any of them makes the block fail the prefix check, and the request can get a 400 error. Make the history append-only:

- Return each assistant turn exactly as the API gave it to you.
- Put new content only at the end of the conversation.
- Leave `system`, `tools` and earlier messages untouched between requests.